**Q: A client sent me an Excel workbook. It opens fine in Google Sheets, but Claude isn't in the Extensions menu. It shows up in my other spreadsheets, so what's going on?**

The file is still an Excel file, and that is the cause. Claude for Google Workspace (in beta) works only in Google Docs, Sheets, and Slides files, because Google doesn't support extensions in Word, Excel, or PowerPoint files, even when you open them in those apps.

Convert the workbook first with File > Save as Google Sheets, then open Claude in the new file through Extensions > Claude > "Open Claude". For a Word file use File > Save as Google Docs, and for a PowerPoint file use File > Save as Google Slides.